Tracing a skill's usage back to the plugin that delivered it takes an identifier matching what the Plugins API returns. Claude Enterprise organizations find that identifier in `plugin_id`, part of every row from Get Skill Usage (`GET /v1/organizations/analytics/skills`), a beta Claude API endpoint that requires the `read:analytics` scope. A null there does not prove that the skill is unrelated to a plugin, because skills from Anthropic's plugins show null, and so do skills whose plugin is unknown.